**Cost came back null and some attempts crashed: how do I summarize that?**

*Building my own static HTML results page, alongside `report.html`, for an eval hillclimb on a Claude API app. My plan was to default unknown costs to zero and fold crashed attempts into the averages. Fine?*

Both defaults need to change. A cost you couldn't compute is printed as "not measured". It is never shown as `$0`, which would claim the variant cost nothing. Errored and truncated attempts stay out of the mean scores, and you report them as counts placed beside those means. Compute each mean per case over status-ok reps, then over cases, which is how the report builder does it, so your page and `report.html` agree.